The redirect URI of an OAuth app for signing in with Claude (beta) is the address that the browser returns to once sign-in is done. It can be in your product or on your connector's authorization server. You enter one in the **Redirect URI** field while creating the app in the Claude Console. When the product and the connector use different addresses, add the other on the **Settings** tab and click **Save changes**.